**Q: How do I get rid of a skill I uploaded to Claude? And is it gone for good?**

To delete a custom skill you uploaded:

1. Find it in your skills list and click it to view the details.
2. Disable it with the toggle in the upper right corner.
3. Click the "..." button next to the toggle and select "Delete."
4. Click "Delete" in the confirmation prompt.

You can add the skill back by re-uploading the file, so keep a copy if you might want it again. The same "..." menu has a "Download" option. If you only want Claude to stop using the skill, stop after step 2, since disabled skills aren't available to Claude.